A conversation in Claude's Excel, PowerPoint, Word or Outlook add-in (Claude for Microsoft 365, desktop or web) reaches Claude Enterprise reviewers through the Compliance API's local session endpoints. So does one in the Google Docs, Sheets or Slides add-ins, covered in beta. The suffix on `product_surface` names the app: `office_agents/outlook`, `office_agents/word`, `office_agents/powerpoint` and `office_agents/excel` for Microsoft, and `office_agents/google_slides`, `office_agents/google_sheets` and `office_agents/google_docs` for Google. With no suffix, the app is unknown and both vendors' add-ins are possible origins. That bare form is `office_agents`.